**`user_profile_id` on a Claude Platform workspace**

Setting `user_profile_id` in a Create Workspace or Update Workspace call attaches a user profile to that workspace. A user profile represents one end customer and has an ID that starts with `uprof_`. After the attachment, every inference request through the workspace must carry the attached profile's ID, which the Claude API reads from this header:

```text
anthropic-user-profile-id: uprof_011CZkZCu8hGbp5mYRQgUmz9
```

The API rejects a request that names a different ID, and it also rejects one that names no ID.